Session threads exist in multiagent sessions of Claude Managed Agents, where a session's agent hands work to other agents. Each agent in such a session works in a thread. Four operations are available to you on these threads: you can list them, stream them, interrupt them and archive them. The feature is part of multiagent orchestration.